The social-content-engine skill, from Anthropic's small-business plugin, leaves the email unqueued in its Okonkwo Mechanical worked example. The July calendar for this fictional HVAC company includes one text-only email, dated Jul 11, about service-plan renewals. The skill writes the copy and then states plainly that sending is left to the owner: "Paste it into your email tool when you're ready — I haven't queued it anywhere." The email goes out only when the owner moves it into his own tool.